**Q: Sprint planning for our Swift app on iOS 27 beta. Tickets: overnight bulk jobs, file uploads to Anthropic, and counting tokens before a call. All doable with ClaudeForFoundationModels?**

All three fall outside it. Those tickets correspond to batch processing, the Files API and token counting, and the Claude for Foundation Models package (beta) offers none of them. The cause is shared: the package passes along only the capabilities that Apple's Foundation Models provider protocol can express, and that protocol has no representation for these three features. Since the package is not a general-purpose Messages API client, plan that work around direct API access instead. Anthropic's Client SDKs give direct access to the Messages API in other languages.